A language-learning company has tuned how Claude helps its curriculum writers in Slack. The developer chose a model, wrote careful instructions, and applies both with a script. Team leads keep swapping the model, rewording the instructions, or switching Claude off during busy weeks, so results vary between channels.

All three edits are refused under Claude Tag read-only mode, an organization setting that limits manual changes to Claude Tag. With the mode on, claude.ai and Slack reject a person's attempt to:

- turn Claude on or off
- change other setting values, such as instructions and the model

The developer's script is unaffected, since every Claude Tag API endpoint responds the same way with the mode on or off. An organization owner enables it in claude.ai as **API / Terraform read-only mode**. The API is in beta and limited to Claude Enterprise organizations.